Two events start the end-to-end tests of the Claude Agent SDK for Python in CI (continuous integration): a manual workflow dispatch, and a push to the `main` branch, which is handled via GitHub Actions. The tests in the `e2e-tests/` directory cannot run without an Anthropic API key, and in CI that key comes from GitHub Secrets under the name `ANTHROPIC_API_KEY`.